**Q: I assumed Claude writes the math question first and then thinks up three wrong answers. Is that how the `k12-check-for-understanding` skill does it?**

No, the order is reversed. Anthropic's skill has Claude build a map of student errors before it writes any item, drawing on the errors prioritized in `references/learning-commons-kg.md`. Each row lists an error pattern, whether it is a prerequisite gap or on-grade, and the feature that the stem (the question text) needs so that a student reasoning that way gets the chance to show it. The map is internal working and appears in neither output file. The skill's stated reason is that a distractor, or wrong choice, "invented after the stem was written comes out merely wrong rather than plausible", and it discriminates nothing.